On his first day at a shipping firm, Andrei is told that Claude Code traffic goes through a server the company hosts itself and that he should use his normal company login. He has no personal Claude account and wonders where the sign-in happens.

His employer runs a Claude apps gateway, a self-hosted gateway that signs developers in with the organization's identity provider and routes inference to the cloud provider the organization configures. When an organization runs one, its developers authenticate to Claude Code with corporate SSO (single sign-on).

Andrei has two places to do it. He can use the `/login` command in Claude Code:

```text
/login
```

He can also sign in from VS Code. Either way he uses corporate SSO. This route applies when the organization runs a self-hosted Claude apps gateway.